# Pulling eval data from a Messages API span

Building an eval from real Claude API traffic means collecting the system prompt, the input, and the answer for each request. With OpenTelemetry tracing in Full content mode (the default, Metadata only, omits this text), the API's `anthropic.messages.create` server span has all three. Read the response from `gen_ai.output.messages`, take the request's messages from `gen_ai.input.messages`, and get the system prompt from `gen_ai.system_instructions`.